Tomás runs the platform team at a software company and has set up his own system for gathering telemetry from Claude Code. He wants to know whether plugin entries meant for that system get altered or blocked on the way, and whether it matters which plugin sends them.

Claude Code's built-in `telemetry` mod decides by the entry's `to` field, which names where the entry goes. The default value, `anthropic`, belongs to the mod itself. The value `collector` means the telemetry collector an operator configured, and the mod passes such an entry on beneath untouched, whoever the caller is. The mod's gate lets a `telemetry.log` for `collector` go on from any caller, including plugins whose first-party rows it would refuse.

The `to` field only routes the entry. It is never part of a row.